**Q: Quick check on the colors in a claude-for-legal tabular review: a gray cell means it needs my review, correct?**

Not quite. Light gray (`#EFEFEF`) marks the `not_present` state. The cells that call for your attention are light yellow (`#FFF2CC`), a fill that covers both `unclear` and `needs_review`. A cell in the `answered` state has no fill at all.

These three fills come from the Excel Output Spec of the tabular-review skill in Anthropic's corporate-legal plugin, which colors the cells of the `Review` sheet, the main grid, according to each cell's state. Because two states share the yellow fill, color alone does not separate `unclear` from `needs_review`.